**Errata for a team wiki page titled "Claude on the clouds"**

Four statements on the page were wrong or too broad. The corrected text follows each one.

**Was:** "Claude on Google Cloud is one product, and the Vertex AI feature list covers it."
**Now:** Anthropic's docs name two offerings. "Claude Models on Google Cloud (Google managed)" is Claude on Vertex AI, and Vertex AI availability describes only that one. "Claude Models on Google Cloud (Anthropic managed)" has its availability covered separately.

**Was:** "The 5.6 models on Microsoft Foundry are always Hosted on Anthropic."
**Now:** That restriction belongs to Claude Opus 5.6. Claude Sonnet 5.6 can be deployed on Foundry as Hosted on Anthropic or as Hosted on Azure.

**Was:** "Compaction is in beta on Amazon Bedrock, so every compaction mode works with Claude Fable 5.2."
**Now:** The platform-level beta status is correct, but the conclusion is not. For Claude Fable 5.2 and Claude Mythos 5.2 on Bedrock, the docs list neither model for keep-tail compaction, background compaction, on-demand compaction or the tool runner's compaction helper. Applications should not count on any of the four.

**Was:** "Token counting is unsupported for Claude Mythos 5.2 on Amazon Bedrock."
**Now:** Its status for Claude Mythos 5.2 and Claude Fable 5.2 on Bedrock is unconfirmed. That label means no verification either way, so the wiki may claim neither that it works nor that it fails.